**Custom pages beside `report.html` in Claude API eval work**

A custom page, in the eval and hillclimb tooling of the `claude-api` skill, is an extra HTML view written when a guide calls for one or when the user wants something that the report builder's `report.html` does not show, such as a chart or a dashboard. It is one static, self-contained `.html` file. It gets its own filename and never takes the name `report.html`. The file lives in the flow directory, the folder holding one flow's run data (`.claude/hillclimb/<flow>/` in the built-in layout), and the script that builds it sits beside it.